Clara is cleaning up Terraform files and considers deleting the lines that say where a workspace's retained safety data is kept. She also has an older workspace that won't switch to her company's own storage.

In the Anthropic Terraform provider's `anthropic_beta_workspace` resource, `inference_data_privacy.safeguards_storage` says where data retained by Anthropic's safeguards systems goes. If the argument is left out, a new workspace gets `internal` (no External Storage), or `none` when the organization has zero data retention. An existing workspace keeps the value it has, because Terraform manages only the members you set; deleting the lines plans no change and detaches nothing.

For the older workspace, the provider documentation says that if an existing Workspace can't change to `external`, you create a new one with that storage. Clara adds another `anthropic_beta_workspace` resource with `safeguards_storage = { external = { external_storage_id = "estrg_..." } }`.